**Does "idle" on a Managed Agents session mean the agent has finished? I'm writing the exit condition in Java.**

Not always, so read the stop reason before leaving. An idle event whose stop reason is `requires_action` means the session is waiting on your client, for example for a decision on a paused tool call. The loop must keep streaming in that case. Break only for an idle event with another stop reason:

```java
if (event.isSessionStatusIdle()) {
    if (!event.asSessionStatusIdle().stopReason().isRequiresAction()) break;
}
```

`event` is one item from the stream opened in the Anthropic Java SDK with `client.beta().sessions().events().streamStreaming(session.id())`. An unconditional `break` on `isSessionStatusIdle()` would end the loop while the session still expects an answer from you.